Producing a plan comes first, and applying it follows on confirmation. That order, summed up as "Plan first, apply on confirm," is the stated approach of a Claude marketplace plugin that clears regenerable caches and reaps stale git worktrees that are clean and already pushed on Macs running Claude Code agents. The plugin that works this way is MSApps Mac Agent Hygiene.